**Overriding `vcs.*` keys with `OTEL_RESOURCE_ATTRIBUTES`**

`OTEL_RESOURCE_ATTRIBUTES`, the environment variable for custom OpenTelemetry attributes in Claude Code, can replace a repository attribute that Claude Code derived from the `origin` remote. Declare the `vcs.*` key there, for example when HTTPS and SSH clones of one repository report different URLs. One key changes the behavior of the rest: if you declare `vcs.repository.url.full`, Claude Code reports only the keys you declare, so add every other `vcs.*` key you want, such as `vcs.owner.name` or `vcs.repository.name`.